A music-streaming service cleans up track metadata with dynamic workflows, runs in which many agents share a job. In one week the developer sees a run fail, a run move slowly, and a run never start. On a self-hosted Claude Managed Agents server, each symptom points to a different limit.

- **The failure:** A run that requests more agents in total than `workflows.max_agents_per_run` (default `1000`) ends in an error.
- **The slow run:** Only `workflows.max_live_threads_per_run` agents (default `64`) exist at once in a run, and the others wait.
- **The refusal:** When a session has `workflows.max_open_runs` runs open (default `10`), the server refuses to start another.

The first two limits can be raised in the settings file. The third can't go higher, because `10` is also its maximum.